**What a standard artifact in Claude Cowork is**

Standard artifacts are the type of artifact that Claude Cowork now makes. Anthropic's claude.com changelog describes them as "the same artifacts you get elsewhere in Claude, the kind that launched first in Claude Code." They are therefore not a format particular to Cowork. Claude Code had this kind of artifact first, and Cowork adopted it later.